With no data event logging configured, AWS CloudTrail still records vault and webhook operations on Claude Platform on AWS, yet it records none of the other Claude Managed Agents operations. Those others are Data events, and capturing them means explicit configuration plus additional CloudTrail charges. Vault and webhook operations sit with rate limit increase request, compliance, telemetry destination, external key and workspace operations in the category that is logged by default, called Management events.